# Worked example: an idle dashboard on a Zoom RTMS integration

Suppose a developer has a backend that ingests Zoom RTMS media and a web dashboard meant to display the results. One session should be active, yet the dashboard shows nothing. The developer turns to the RTMS runbook in the partner-built Zoom plugin of anthropics/knowledge-work-plugins.

The first question is architectural. The runbook defines RTMS as backend-first media ingestion, with an optional frontend that should consume backend outputs through WebSocket, SSE or the like. Had the dashboard been built on a frontend-only assumption about RTMS, the runbook would call for a redesign before anything else. Here a backend exists, so the developer probes it:

```bash
curl -sS "$RTMS_BASE_URL/api/health"
curl -sS "$RTMS_BASE_URL/api/pipeline/status"
```

The health call is expected to return JSON for a healthy, living service, and the status call is expected to show the right active session count. In this scenario both do, with one active session visible.

The runbook's fast decision tree has an entry for this symptom: a frontend that appears idle points to the backend bridge not being connected, and it is not an RTMS source issue. A handshake or auth error would have led elsewhere, to a wrong credential pair or a wrong session ID field. The developer therefore examines the bridge between dashboard and backend.

Later, the backend begins losing its connection unexpectedly. The runbook links unexpected disconnects to missing heartbeat handling, so the developer checks for protocol-compliant ping/pong handling, an explicit reconnection strategy, and tracking of one active connection per stream or session reference.